After changing the instructions for how his fake hotel policies should look, Kwame wants a fresh sample built from the revised instructions, with the first sample left out.

The Claude Cookbook's Python notebook "Generate synthetic test data for your prompt template", which runs `claude-sonnet-5-5`, keeps these two things in separate variables. `USER_EXAMPLES` is the list of test cases collected so far. `planning_text` holds Claude's plan for realistic variable values, including Kwame's edits. To regenerate from the edited plan, he empties the list and leaves the plan as it is:

```python
USER_EXAMPLES = []
result = get_test_data(prompt_template, USER_EXAMPLES, planning_text)
```

`get_test_data` is a helper defined in the notebook. It appends the edited plan to the prompt and tells Claude to follow that plan instead of writing a new one, so Kwame's next sample is generated from his plan with no earlier examples supplied.